**Letting an agent analyze code without changing it**

When the task for a Claude Code or Agent SDK agent is to examine code and leave it unmodified, its container shouldn't have write access to that directory. First deal with credentials, since they can be exposed through reading alone: remove or sanitize sensitive files, and think about bringing in just the required source files or filtering in the style of `.dockerignore`. Then attach the directory to the container as a read-only mount, which Docker marks with `:ro`:

```bash
docker run -v /path/to/code:/workspace:ro agent-image
```